A property-management firm closed one branch, and a cleanup script is working through its staff, deleting each account from the firm's Claude Enterprise organization. The branch's office manager, who also administered membership for Claude, can't be removed by the script. The developer's workaround is to demote her first and delete her second.

That fails at the first step. In a Claude Enterprise organization, members who hold an administrative role, such as owner or membership admin, cannot be modified or removed through the Admin API. A role update is a modification, so it is ruled out along with `DELETE /v1/organizations/users/{user_id}`.

Administrative roles are assigned in claude.ai organization settings, outside the API. The script should set such members aside for a person to handle, and each member's role is visible in a lookup with the Python SDK:

```python
client = anthropic.Anthropic()

users = client.organization.users.list(email="office.manager@example.com")

for user in users:
    print(f"{user.id}: {user.email} ({user.role})")
```